Kwame is a research software engineer in a university lab. His pipeline needs Claude's answer as named fields that a script can parse, and he also wants a follow-up run to carry on the same conversation.

Two outputs of the Claude Code Base Action, the GitHub Action that runs Claude Code in workflows, cover these needs. The `structured_output` output is a JSON string containing structured output fields. It comes with a condition: `--json-schema` has to be provided in `claude_args`, the input that passes additional arguments directly to the Claude CLI. Kwame therefore adds that flag to his first step.

The `session_id` output is the Claude Code session ID. It can be used with `--resume` to continue the conversation, so Kwame takes the ID from the first run and supplies it with `--resume` for the follow-up.